**Does a Claude AI use policy replace our confidentiality rules?**

*We have no written AI policy, and I'm dreading it. I picture a long document that rewrites all our confidentiality rules for the AI era before staff can touch Claude.*

The job is much smaller than that, and lacking a written AI policy is normal. For a nonprofit on Claude Team or Enterprise, write something short first, about one page that leadership signs, and treat it as a living document that you revise over time. You aren't starting from scratch either. Your existing confidentiality rules still apply, and the AI use policy mostly says how those rules carry over to Claude.